# Releasing a Slack channel from Terraform without removing it from Claude Tag

This how-to covers the Claude Tag API, a beta available only to Claude Enterprise organizations, as managed through Anthropic's Terraform provider. The `anthropic_beta_claude_tag_slack_channel` resource declares one Slack channel's Claude settings. Follow these steps when Terraform should let go of that channel and the channel should stay in Claude Tag.

**1. Swap the resource block for a `removed` block.** Point `from` at the address that the resource had, and set `destroy = false` inside `lifecycle`:

```hcl
removed {
  from = anthropic_beta_claude_tag_slack_channel.incidents

  lifecycle {
    destroy = false
  }
}
```

**2. Handle Bundle attachments the same way.** Search the configuration for `anthropic_beta_claude_tag_bundle_target` resources that belong to the channel. Each one attaches a Claude Tag Bundle, and destroying one detaches that Bundle. To keep the attachments, put a `removed` block with `destroy = false` in the place of every such resource.

**3. Run `terraform apply`.** The channel stays in Claude Tag, and Terraform no longer manages it.

The `removed` block matters because the alternative is destructive. Destroying the channel resource is how a channel is removed from Claude Tag, and that removal is permanent. It deletes the channel's settings, sessions, memory and other Claude Tag data. The deletion happens even when Terraform was not the tool that set the channel up, so an imported channel is just as exposed as one that Terraform created.